# Worked Example: Checking One Zoom Webhook Signature

A webhook request arrives at your server, and you need to confirm that Zoom sent it. The partner-built Zoom plugin for Claude, in the anthropics/knowledge-work-plugins GitHub repository, gives this function in its webhook verification reference:

```javascript
const crypto = require('crypto');

function verifyWebhook(req) {
  const signature = req.headers['x-zm-signature'];
  const timestamp = req.headers['x-zm-request-timestamp'];
  // Prefer raw body bytes captured by your framework to avoid JSON re-serialization mismatches.
  const body = req.rawBody ? req.rawBody.toString('utf8') : JSON.stringify(req.body);
  
  const message = `v0:${timestamp}:${body}`;
  const hash = crypto
    .createHmac('sha256', WEBHOOK_SECRET_TOKEN)
    .update(message)
    .digest('hex');
  
  const expectedSignature = `v0=${hash}`;
  
  return signature === expectedSignature;
}
```

The function first reads two headers. The request signature comes from `x-zm-signature`, and the request timestamp comes from `x-zm-request-timestamp`.

Next it chooses the body text. If the framework captured the raw bytes, the code converts them with `req.rawBody.toString('utf8')`. Otherwise it falls back to `JSON.stringify(req.body)`. The reference prefers the raw bytes because they avoid mismatches caused by re-serializing parsed JSON.

The third stage joins `v0`, the timestamp and the body with colons to form the message. An HMAC-SHA256 of that message, keyed with the webhook secret token, is written out as hex.

Finally the code puts `v0=` in front of the hash and compares the result with the signature header. Note that `v0` appears twice with different punctuation: a colon follows it in the message, and an equals sign follows it in the expected signature.

This function uses the timestamp only as part of the message. The same reference lists checking the timestamp to prevent replay attacks as a security best practice, along with always verifying signatures, using HTTPS endpoints only and keeping the webhook secret secure.